**Briefing: the July 2026 rollout of Claude Cowork on web and mobile**

**What happened.** Anthropic posted a changelog entry on claude.com, dated July 7, 2026, with the title "Claude Cowork is now available on web and mobile". Cowork, a way of working in Claude that runs tasks in sessions, now reaches those two surfaces in addition to desktop.

**Status and audience.** The entry was marked Beta. Its account type was given as Individual, and its surfaces as Web and Mobile.

**Timing.** Access was not switched on for everyone on the day of the announcement. Anthropic said that it was rolling the release out over several weeks.

**Order of plans.** The Max plan was placed first in line. Anthropic said that more plans would follow.

**A related change.** The same entry stated that Chat and Cowork now share a home. In practical terms, a user's projects and artifacts from both are found in one place.

**How to read the date.** July 7, 2026 marks the announcement of a staged rollout. For a person on a plan other than Max, Anthropic's statement at the time was that their turn, if their plan was among those to follow, came after Max subscribers during a rollout spanning several weeks.